Customer cost and customer waiting time both depend on the effort setting when a company ships coding agents, so the choice of default matters. One enterprise vendor picks whichever reasoning level strikes the best balance between cost and results, and historically a high effort setting has been that choice. The vendor is Factory, a builder of AI coding agents for the enterprise, and the policy was stated by Zimu Li, a Member of Technical Staff there.